**Direct calls succeed, proxied calls don't: a beekeeping log on Node.js 24**

A hive-inspection app for beekeepers turns field notes into summaries with `claude-opus-5-6`, using the Anthropic TypeScript SDK on Node.js 24. Everything works until the developer sends the traffic through a proxy. The proxy address is correct, and `package.json` shows version 8 of the package that supplies the proxy object.

That version is the likely cause. The SDK uses the `fetch` built into Node.js, and on Node.js 22 and 24 that built-in `fetch` doesn't work with the `ProxyAgent` class from `undici` 8. Version 7 also provides `ProxyAgent` and is the one to install, with the major version named explicitly:

```bash
npm install undici@7
```

The client code then passes the agent through `fetchOptions`:

```typescript
import * as undici from "undici";

const proxyAgent = new undici.ProxyAgent("http://localhost:8888");
const client = new Anthropic({
  fetchOptions: { dispatcher: proxyAgent }
});
```